**Adding a help-desk pointer to Inference hooks denials**

*Must our server repeat "ask IT for an exception" in every deny response, or can that be set once?*

Set it once. Claude Enterprise Inference hooks have a **Custom blocked prompt message** setting that takes up to 500 characters, typically who to contact or where to request an exception. The text is appended to the error that an end user sees whenever your AI security server, the server that returns allow or deny verdicts, denies a request or a file (file checks are in beta).

The final message is the server's per-request `deny_reason`, when present, then a blank line, then your text:

```
<deny_reason from your server>

Contact the IT help desk to request an exception.
```